**Follow-up questions in the TRES feedback skill**

The TRES Finance plugin for Claude Code, a plugin for blockchain accounting workflows, includes `tres-request-skill-update`, a skill that collects feedback about the plugin. Once the feedback has been assigned a category, Step 3 ("Dig Deeper") tells Claude to ask follow-up questions suited to that category. Claude is to ask one or two at a time, keep the exchange conversational rather than interrogative, and drop any question the user has already answered. The aim is enough detail that a reader can grasp the context and act without coming back with questions.

Problem reports get diagnostic questions. For a bug, the skill has Claude ask what exactly happened, what was expected instead, what the user was doing (the steps to reproduce), what any error message said, and whether there is a specific example such as a tx hash, wallet address or input. For an MCP or data issue, Claude asks which MCP tool or query was involved, what came back and what was wrong with it, what the data should have looked like, and which query or identifiers were used.

Proposals get questions about need. Feature requests and improvements cover the problem to be solved, how the user copes today, the ideal experience and how often the need arises. New skill ideas cover the workflow to automate, who on the team would use it and how often, a concrete example, and the data source (TRES MCP, external API or local files).

Reactions get questions about the experience. Positive feedback covers what worked well, what was a pleasant surprise, the workflow or use case where it shined, and what could make it even better. General feedback covers which part of the experience is meant, what was confusing or unclear, and what would have improved it.